To judge a change tested in an eval-based latency search on a Claude API workload, a reader looks first at its ratio to the baseline (the current setup) and the interval around that ratio, then at quality, then at cost per task. The comparison uses the baseline as measured in the very pass that ran the change, not a baseline from another pass. These figures sit together in the lever's row of the options table, in the Result column.